**Troubleshooting the Python expense example for Programmatic Tool Calling**

These checks apply to the Claude Cookbook tutorial on Programmatic Tool Calling (PTC), published November 24, 2025. PTC is the Claude API capability that lets Claude write code to call tools.

**The example does not run in your environment.** Compare your versions with the tutorial's requirements. Python must be 3.11 or higher, and the Anthropic Python SDK must be at least 0.72. An Anthropic API key is also required. The model string in the code is `claude-sonnet-4-6`, so check it for typos.

**The API key is not in place.** The tutorial keeps it in a `.env` file as `ANTHROPIC_API_KEY=your_key_here`, with your own key substituted. It calls `load_dotenv()` first and creates the client afterwards, passing no arguments:

```python
from dotenv import load_dotenv
import anthropic

load_dotenv()
client = anthropic.Anthropic()
```

**Parsing code expects the wrong result shape.** All three mock tools return a JSON string that is to be parsed with `json.loads()`, but the parsed types differ. The tutorial records this in a "RETURN FORMAT" passage within each tool's description, along with a sample output.

| Tool | JSON string contains | Parsed type |
|---|---|---|
| `get_team_members` | An array, not wrapped in an outer object | list |
| `get_expenses` | An array, with no outer `'expenses'` key | list |
| `get_custom_budget` | A single object, not an array | dict |

The sample given for `get_custom_budget` is:

```json
{"user_id": "ENG001", "has_custom_budget": false, "travel_budget": 5000, "reason": "Standard", "currency": "USD"}
```

If you rewrote the descriptions, confirm that these passages are still there.